**I maintain a wrapper library that must support two Claude API versions. How do the rules for `temperature` and friends differ between them?**

On API version `2023-06-01`, an invalid `temperature` value returns a 400, and the value must fall within 0.0-1.0. On API version `2026-10-21`, any `temperature`, `top_p` or `top_k` returns a 400 on every model, whatever the value, so strip all three sampling parameters there.

The model matters as well. Claude Opus 5.6, Claude Sonnet 5.6, Claude Opus 5.5, Claude Opus 5, Fable 5/5.1/5.2, Opus 4.8 and Opus 4.7 have these parameters removed and return 400 when sent any of them. The exception is Claude Sonnet 5.6, which can accept a default value before API version `2026-10-21`.